**I'm new to our Claude API setup and a teammate mentioned "External Storage." I assumed that's disk space Anthropic hosts for us. Is that right?**

It's the other way around. An External Storage object represents a storage bucket in your organization's own cloud account, either an Amazon S3 bucket or a Google Cloud Storage bucket. Anthropic writes inference data to that bucket from each Workspace the storage is attached to, so the attachments determine which Workspaces' data arrives there.

In API responses the object is a `BetaExternalStorage`, and you can recognize it by its `type` field, which is `"external_storage"`. You get one back from `POST /v1/organizations/external_storage`, the call that registers a bucket. That endpoint is in beta and requires `efs-2026-10-01` in the `anthropic-beta` header.